**Checking `/.well-known/mcp-registry-auth` before login**

`/.well-known/mcp-registry-auth` is the path where a domain serves its proof record for HTTP authentication to the official MCP (Model Context Protocol) Registry, which is in preview. Test it before running `mcp-publisher login http`. The Registry sends a `GET` over HTTPS with `Accept: text/plain` and `User-Agent: mcp-registry/1.0`. It requires `200 OK`, follows no redirects, accepts at most 4096 bytes, allows 10 seconds, and connects from Google Cloud addresses to a public address. This command sends the same request:

```bash
curl -sS -o - -w '\n%{http_code}\n' \
  -H 'Accept: text/plain' \
  -A 'mcp-registry/1.0' \
  https://example.com/.well-known/mcp-registry-auth
```